Because every org names and cuts its severity levels differently, a single generic scale cannot stand in for a team's own. For that reason Claude, working with the claude-tag-oncall plugin, is told to prefer the levels recorded in the team's section of the oncall memory and to use the team's wording. General severity reasoning is a fallback, meant for when that memory says nothing or when Claude has to make a case for a level. This rule of precedence appears in the checklists of the `incident-investigate` skill.